**I have a vault with my MCP credentials. How does a Managed Agents session in PHP get them? Also, I can't find `BetaManagedAgentsAgentParams` under `Anthropic\Beta\Agents`.**

That class belongs to `Anthropic\Beta\Sessions`, so change your import. For the credentials, pass the vault's ID in the `vaultIDs` array when you create the session:

```php
use Anthropic\Beta\Sessions\BetaManagedAgentsAgentParams;

$session = $client->beta->sessions->create(
    agent: BetaManagedAgentsAgentParams::with(
        id: $agent->id,
        version: $agent->version,
    ),
    environmentID: $environment->id,
    asyncTools: ['type' => 'enabled'],
    vaultIDs: [$vault->id],
);
```

The vault should contain credentials for the MCP server URLs that the agent declares. `BetaManagedAgentsAgentParams::with` references an existing agent by `id` and `version`. This code targets Claude PHP SDK 1.0.0 or later, because earlier versions require a `type:` argument on most `::with()` calls.